**Upgrading users of a pinned Claude Code deployment**

Moving a team to a newer model takes two steps when its third-party Claude Code deployment is pinned, meaning that aliases are fixed to version-specific model IDs. First change the IDs to the new version, then redeploy. The IDs live in four environment variables, one per model family: `ANTHROPIC_DEFAULT_FABLE_MODEL`, `ANTHROPIC_DEFAULT_HAIKU_MODEL`, `ANTHROPIC_DEFAULT_SONNET_MODEL` and `ANTHROPIC_DEFAULT_OPUS_MODEL`.